# Forum thread: "Claude Sonnet 4.6 with no thinking, on Amazon Bedrock?"

**Question.** We tag product reviews with Claude Sonnet 4.6 on Amazon Bedrock (bedrock-runtime), and our Messages API requests turn off thinking so that the label comes back with no reasoning first. Another team wants the same job on Amazon Bedrock, the platform without the bedrock-runtime label, and maybe later on Microsoft Foundry (hosted on Azure). Can we keep the model?

**Answer.** Not if thinking has to stay off. Claude Sonnet 4.6, along with Claude Opus 4.6 and Claude Opus 4.5, isn't listed for turning off thinking on either of those two platforms. Those three models have the feature on the Claude API, Amazon Bedrock (bedrock-runtime), Claude Platform on AWS, Claude Models on Google Cloud (Anthropic managed and Google managed) and Microsoft Foundry (hosted on Anthropic).

Six models can turn off thinking on every supported platform, both of your targets included. Claude Opus 4.8, Claude Sonnet 5 and Claude Haiku 4.5 form one set. Claude Opus 5, Claude Haiku 5.5 and Claude Sonnet 5.5 form the other, and they allow it only at `high` effort or lower.

**Follow-up.** If we change models anyway, is thinking off still the right setting?

**Answer.** Measure `low` effort first. Effort is the level you lower for faster or cheaper responses, and low effort works on models that allow thinking off as well as on models that always think. Code that turns off thinking breaks on the second kind, such as Claude Sonnet 5.6. Thinking off is the choice when a short task is measurably too slow even at `low` effort.